# Code review: model overrides in a Claude Code project under an allowlist

**Context.** The organization's managed settings limit Claude Code with this allowlist:

```json
{
  "availableModels": ["sonnet", "haiku"]
}
```

The change under review adds the same frontmatter line to one subagent and one skill, and sets `advisorModel` to an Opus model:

```yaml
model: opus
```

**On the subagent.** `availableModels` covers the `model` field in subagent frontmatter, and this list permits no Opus version. The request won't fail: Claude Code runs the subagent on a fallback model and, in interactive sessions, warns when it substitutes a top-level subagent's model. Moving the choice to the Agent tool's `model` parameter, `CLAUDE_CODE_SUBAGENT_MODEL`, or an agent team teammate doesn't help, because those are covered too, and a teammate's fallback isn't reported at all. The `/agents` wizard's picker (v2.1.197 and earlier) and the dispatch picker for background agents are also restricted. If the list permitted some Opus version, then on the Anthropic API and Claude Platform on AWS the alias would resolve to the newest permitted one. Before v2.1.222, a subagent or teammate alias fell back like any other blocked value on every provider.

**On the skill.** Claude Code ignores this blocked override, and the skill runs on the session model. If it runs in a subagent, it follows the subagent behavior above. Commands work the same way. Administrators who want to keep a skill or command off an excluded Default model must also set `enforceAvailableModels`.

**On the advisor.** A blocked `advisorModel` setting disables the advisor for the session. Passing the same model through `--advisor` is stricter: Claude Code exits with an error at launch. A background session is the exception and starts without the advisor.